**Why Cowork can appear although `coworkTabEnabled` is `false`**

On a third-party (3P) deployment of Claude Desktop, having `coworkTabEnabled` set to `false` does not keep Cowork off in one case: Unified Claude opens with Cowork turned on at any launch later than 12:00 PM PT on November 10, 2026, if another setting has no value. That setting is `desktopHome`, which is treated as `standard` when unset. Release v4.4212.0 announced this on 2026-10-29 and marked it as breaking.